**Which installs skip testing before a CA is revoked?**

An install of a Claude Enterprise MCP tunnel that handles no requests, or whose certificate authority (CA) has expired or been revoked, is exempt, though its CA is never dropped from the in-use list. All others must prove they work on the CA being kept. Revocation also waits while a replacement is in progress; one that stopped at the two-CA limit is not treated as in progress. Research preview tunnels qualify from release 3.0.0. The proof required is a passing tool call test.